A university IT administrator has been asked two questions by the provost: what does the institution's activity look like day by day, and how active is each person? Both answers come from the beta organization analytics resource in the Anthropic TypeScript SDK, through two separate methods.

For the daily picture, `client.beta.organization.analytics.summaries.list({ ...params })` calls GET /v1/organizations/analytics/summaries. Its return type, `BetaAnalyticsSingleDayActivitySummariesPageCursor`, is a paged list of single-day activity summaries. For activity by person, `client.beta.organization.analytics.users.list({ ...params })` calls GET /v1/organizations/analytics/users and returns `BetaAnalyticsUserActivitiesPageCursor`, a paged list of user activities.

```typescript
// client: Anthropic TypeScript SDK client; params: request parameters
const daily = await client.beta.organization.analytics.summaries.list({ ...params });
const people = await client.beta.organization.analytics.users.list({ ...params });
```

The analytics `users` method is a different resource from `client.beta.organization.users`, which calls GET /v1/organizations/users when listing.